**SEP-3392: where dated snapshots and `draft/` directories go**

SEP-3392 (Extension Lifecycle, created 2026-09-25) reorganizes the layout of Model Context Protocol (MCP) extension repositories. Some repositories, `ext-apps` and `ext-tasks` among them, kept dated snapshots and `draft/` directories directly under `specification/`. The SEP moves these under the extension's own directory, inside its stage directory. For the Tasks extension, classified as Beta, a snapshot's path becomes:

```
specification/beta/tasks/2026-07-28/
```